An asset-comps competitive map, as specified in the `anthropics/life-sciences` repository, has eight required parts: the bottom line; one table of main rivals against the subject asset; standard-of-care baseline context; adjacent targets (different targets, same clinical outcome); a temporal projection of the landscape at expected launch; combination threat analysis; withdrawn or failed programs with their lessons; and gaps. If no withdrawn programs or gaps were found, the map says so. Each program is described once, where it matters most, and elsewhere is mentioned by name with only the point added there.